`autoCreate` is a Zoom user-creation action that, according to the Zoom plugin's "User and Meeting Creation Chain" guide in anthropics/knowledge-work-plugins, creates a pre-activated user. The account is active immediately and no activation email is required, and the guide recommends the action for automated provisioning. One condition applies: the guide notes that user type 2, Licensed, is required.

```javascript
action: 'autoCreate',  // User is immediately active
```
```javascript
type: userInfo.type || 2,  // 2=Licensed (required for autoCreate)
```